**What does combining the member and group write scopes get me that neither gives alone?** *I've run the Claude Enterprise Admin API for a while with these on separate keys, and I'm wondering whether merging them buys anything.*

Three actions call for `write:members` and `write:rbac_groups` selected together on an Enterprise Admin API key:

* Giving an existing member the `managed` role through a role change
* Setting the `managed` role on an invite
* Assigning groups on an invite

If your automation does any of these, put both scopes on the key that makes the call. Neither write scope includes read endpoints, so add `read:members` or `read:rbac_groups` when the same key also looks up members, invites, roles, or groups.